**Q: I'm budgeting for Claude in Microsoft Foundry. I assume Anthropic invoices us separately and I just pay Azure for the hosting?**

That assumption is off. When you use Claude in Microsoft Foundry, you pay for the Claude usage itself through the Azure Marketplace. The billing unit is the Claude Consumption Unit, so expect to see that term when you look at charges. Cost management happens through your Azure subscription. This Marketplace billing in Claude Consumption Units applies to both deployment types in which Claude is offered in Foundry resources, Global Standard and US Data Zone Standard. For the budget, treat Claude as Azure Marketplace spend under the subscription you use for Foundry.